**I was going to `export ANTHROPIC_CUSTOM_HEADERS` for the `ant` CLI. Only `ant` looks at that variable, correct?**

No. `ANTHROPIC_CUSTOM_HEADERS` adds HTTP headers to requests from `ant`, the Claude API command-line tool (latest version), but it has other readers. Once exported, it makes every program in the same terminal that reads it send those headers too. Claude Code is one of them, and so are programs that use the SDK.

If the headers are meant for a single `ant` call, set the variable in front of that command instead of exporting it:

```bash
ANTHROPIC_CUSTOM_HEADERS="X-Team: docs
X-Environment: staging" ant models list
```